**Choosing a read for Linear issues**

The caller's own Linear issues are reached through `viewer { assignedIssues createdIssues }`. For the issues of one team, project or cycle, the query starts at that object and selects its `issues` list. A workspace-wide listing comes from `issues(filter, orderBy, first, after)`. When only one issue is wanted and either its UUID or its human identifier (like "ENG-123") is known, the field to call is `issue(id:)`. These reads appear in the Linear GraphQL API reference of the linear-api skill in claude-tag-plugins.

```graphql
team(id) { issues(...) }
project(id) { issues(...) }
cycle(id) { issues(...) }
```